**Q: I got pulled into a meeting halfway through the legal-clinic setup interview. How does it work out whether to start over when I come back?**

The cold-start-interview skill in Anthropic's claude-for-legal repository has Claude read `~/.claude/plugins/config/claude-for-legal/legal-clinic/CLAUDE.md` and act on its state. If the file doesn't exist, Claude starts the interview. If it contains `<!-- SETUP PAUSED AT: -->`, Claude greets you and offers to resume from that section. A file with `[PLACEHOLDER]` markers but no pause comment means the template was never completed, so Claude offers to start fresh or resume where the placeholders begin. A populated file, with no placeholders and no pause comment, counts as already configured, and setup is skipped unless you pass `--redo`.